Suppose you prefer pnpm over npm and want Claude Code to respect that in all the projects on your computer, or you always want test suggestions regardless of the codebase. Preferences like these are personal rather than tied to one repository, so they belong in the machine-wide instruction file. In Claude Code that file is `~/.claude/CLAUDE.md`, and a line there such as "I use pnpm, not npm" reaches every project on that machine.